**Building a small helper: `stopped_result()` in Python**

An agent that uses async tools on the Claude Messages API sometimes has to close a call whose latest `tool_result` has `status: "running"`. The closing block has a fixed layout, so one function can produce it:

```python
STOPPED = "This tool call was stopped before it finished. Its outcome is unknown."

def stopped_result(tool_use_id, job_label, unsent_output=""):
    parts = [job_label, unsent_output, STOPPED]
    return {
        "type": "tool_result",
        "tool_use_id": tool_use_id,
        "content": " ".join(p for p in parts if p),
        "status": "failed",
    }
```

The list order matters: the identifier of the work, such as a job ID, leads; output that Claude hasn't received follows; the stop sentence comes last.

The helper only builds the block. Its caller has three things to check in `messages` before placing it.

1. **Has Claude responded since this call's last result?** If so, add the new block. If not, overwrite the last result so that the call doesn't get a second one. When the overwritten block is a progress update (a later running result that carries output), pass its output in through `unsent_output`, because it disappears otherwise.
2. **Does the last response hold a `tool_use` block with no result?** Answer it in the same message as the `failed` result. For a call to `wait`, the tool that Claude uses when it has nothing to do until a result arrives, the recommended answer is `A result arrived.`
3. **Does the last response hold a server tool call or an MCP connector call with no result?** Then the ordinary steps aren't enough, and the separate async tool rules for requests with server tools apply as well.